**Paste-ready deny list for secrets and curl in Claude Code?**

This `settings.json` block does it:

```json
{
  "permissions": {
    "deny": [
      "Read(./.env)",
      "Read(./.env.*)",
      "Read(./secrets/**)",
      "Read(./config/credentials.json)",
      "Bash(curl *)"
    ]
  }
}
```

The first two rules deny reads of `.env` files, the third covers the `secrets` directory, the fourth covers a credentials file, and the last blocks `curl` commands. Two limits apply. The Bash rule matches the command text as Claude writes it, so `/usr/bin/curl` gets past it. The Read rules don't stop a script that opens those files itself unless the sandbox blocks it.